**Q: Retries in the Anthropic Python SDK are just for rate limits, yes? I've been handling 500s and dropped connections myself.**

They cover more than that. The Anthropic Python SDK automatically retries connection errors and responses with status 408, 409, 429, or 500 and higher. It uses exponential backoff between attempts and makes 2 retries by default. Your handling of 500s and dropped connections therefore overlaps with built-in behavior.

You can let the SDK do the work and adjust the count with `max_retries`, on the client or through `with_options()`. If you would rather keep your own logic, switch automatic retries off:

```python
import anthropic

client = anthropic.Anthropic(max_retries=0)
```

With `max_retries=0`, the SDK makes no automatic retries.